**Short-lived credentials for MCP tunnel setup**

The credential that an operator requests to get setup through on a Claude Enterprise MCP tunnel isn't kept afterward. Once setup has passed, every one obtained for the install that is still unrevoked gets revoked, and Helm operators remove any `tunnel-setup` Secret. Creating and revoking both fall to an Owner or Primary Owner, who reaches the tunnel's page in claude.ai through **Organization settings > Tunnels**. The credential is the setup token, and it is managed under **Setup tokens**. Research preview tunnels must be on release 3.0.0 or later for these steps.